**Q: I'm building a status report generator on the Claude API with a Skill. What belongs in the Skill and what belongs in the prompt?**

Put the procedure in the Skill and the day's data in the prompt. The Skill's `SKILL.md` file, packaged ahead of time, holds all the rules for a good report: the sections, the tone, how to summarize, and how to handle blockers. The activity log is only a string that you pass in at request time.

That split lets the user prompt be one line. In Python, with the log stored in `activity_log`, the message content is:

```python
f"Generate the daily status report from this activity log:\n\n{activity_log}"
```

The report's sections, tone, and blocker handling all come from the uploaded `SKILL.md`.